# Code review: preparing a new version of a Claude desktop extension

A team on a Claude Enterprise plan maintains a desktop extension, a local MCP server that members install in Claude Desktop. The uploaded release has these two fields in its `manifest.json` (other fields omitted):

```json
{
  "name": "order-lookup",
  "version": "1.0.0"
}
```

The proposed update changes them to this:

```json
{
  "name": "order-lookup-v2",
  "version": "1.0.0"
}
```

**Review comment 1: keep the name.** **Upload new version** expects a file whose `manifest.json` has the same `name` as the existing upload. The `name` needed to be unique when the extension was first uploaded, and an update should leave it unchanged.

**Review comment 2: raise the version.** The new file needs a higher `version`. The corrected fields are:

```json
{
  "name": "order-lookup",
  "version": "1.1.0"
}
```

**Review comment 3: release notes for the team.** Uploading desktop extensions for an organization on a Team or Enterprise plan is done by an Owner. Since this organization is on Enterprise, a member whose custom role sets **Libraries** to **Can manage** can upload extensions as well. To ship the update, open the three-dot menu on the extension's row in **Organization settings > Connectors** and choose **Upload new version**.

**Review comment 4: what members see.** The original upload was added to the organization's connectors, available only to this organization, and members installed it themselves. For those who installed it from the directory, Claude Desktop downloads the update and asks whether they want it the next time they open the app.